The `tags` argument in the `tres-request-skill-update` skill of the TRES Finance plugin for Claude Code is an array sent to the TRES MCP tool `save_ai_conversation_feedback`. It always contains `"plugin-feedback"`. It also holds the category tag, which is one of `"bug"`, `"feature"`, `"improvement"`, `"new-skill"`, `"mcp-issue"`, `"praise"` or `"general"`, and the skill name when one applies. A bug in the plugin's `tres-tx-story` skill would be tagged:

```
["plugin-feedback", "bug", "tres-tx-story"]
```